**Confirming that an effort level took hold on a Claude Managed Agents agent**

An effort level, which sets how hard Claude works on each inference call, can disappear without an error. When an organization's `managed-agents-2026-04-01` beta header doesn't carry the feature yet, Claude Managed Agents drops the field and does not reject the request. The place to catch this is the response of `client.beta.agents.create`, because it repeats the resolved model settings, even those left out of the call. In Python (`anthropic>=0.118.0`), read it from the created `agent` object:

```python
effort = getattr(agent.model, "effort", None)
```

`None` signals the drop. Otherwise `effort.type` holds the level you set, or the model's default if you set none.